**Get Bundle (Claude Tag, beta Organization API)**

Get Bundle is the endpoint in Anthropic's beta Organization API that returns a single Claude Tag Bundle by its identifier. A Bundle holds Plugins, GitHub repository access, credentials, and domains, and it can be attached to Slack channels or workspaces.

```
GET /v1/organizations/claude_tag/bundles/{bundle_id}
```

The response does not include what the Bundle grants. Four other endpoints return that: Get Bundle Plugins returns its Plugins, Get Bundle Repositories its repositories, List Bundle Credentials its credentials (without any secret), and List Bundle Domains its domains.